A People Ops specialist at a logistics company is tired of clicking through screen after screen to answer small questions from leadership, such as who is still behind on reviews. He wonders whether he could simply type the question.

The Windmill HR listing in the Claude marketplace describes Windmill as "the AI-powered performance review platform for People Ops teams" and says its connector "brings your whole review workflow into Claude." The listing puts the idea this way: "Instead of clicking through dashboards, just ask." With the connector added, he writes his request to Claude in plain language. Sample prompts on the listing include "Who hasn't finished their reviews in the Q3 cycle?" and "Summarize the feedback Sarah received this quarter."